During code review at a marina operator, someone objects that the berth-booking agent and the fuel-billing agent point at one stored credential. If the harbor software's logs show a mistake, how will anyone tell which agent made it?

The setup is sound when the credential is a `wag` credential. These belong to workload authorization grants (WAG), a beta feature of Claude Managed Agents, available by request, that lets an agent call an MCP server as itself. A `wag` credential specifies which server to call and says nothing about which agent is calling.

Both agents can therefore share one vault without sharing an identity. Each grant, the short-lived token Anthropic signs to identify the caller, carries the calling agent's own ID, and each agent gets its own access token.